Dana leads a five-person support team that lives in Slack. Each teammate keeps a separate AI chat open in a browser tab and copies answers back into the team channel by hand, so nobody sees how an answer was reached. Dana wants the assistant to sit where the team already talks.

Claude Tag fits this. It puts Claude into a team's Slack workspace as a member. Once Dana, a colleague or an admin has added Claude to the support channel, anyone there can tag Claude with a question, and Claude answers in that thread. Because Claude is a channel member, it has read the channel before replying, it can use the tools connected to that channel, and the whole team can see the exchange and take part in it.